**Local scope (Claude Code MCP servers)**

Local scope is the default scope for `claude mcp add`, the Claude Code command that adds a Model Context Protocol (MCP) server. A server at local scope loads only in the project where you added it, and it stays private to you rather than being shared with your team. Claude Code stores the definition in `~/.claude.json`, under the path of that project.